**Q: My understanding is that the regulatory-legal watchlist ranks some regulators above others rather than treating them all alike. Is that correct?**

Yes. In the profile used by the regulatory-legal plugin from Anthropic's claude-for-legal repository, the section called "Regulators we watch" lists the agencies, bodies, SROs (self-regulatory organizations) and state regulators that are in scope. It also records which of two designations each one carries. A regulator marked "leading" is one of those most likely to drive policy impact, and the others are marked "monitor".

This section appears in the map of current settings that `/regulatory-legal:customize` presents, so you can review the list and its designations there and change an entry without re-running the cold-start interview.